The example output of `ant --debug beta:agents list` opens with five lines. `ant` is the CLI for the Claude API, `--debug` prints its HTTP traffic to stderr, and `beta:agents list` lists agents, a resource in beta.

```text
GET /v1/agents HTTP/1.1
Host: api.anthropic.com
Anthropic-Beta: managed-agents-2026-04-01
Anthropic-Version: 2026-10-21
Authorization: Bearer <REDACTED>
...
```

The request line comes first. Four headers follow: the host, the beta header, the API version and the redacted credential. The ellipsis stands for the remainder of the trace.